# Worked example: creating a Claude API telemetry destination and reading the response

A team's OpenTelemetry collector accepts traces at `/ingest/spans` and needs an authentication header. The team registers it as a telemetry destination:

```bash
curl https://api.anthropic.com/v1/organizations/telemetry_destinations \
    -H 'Content-Type: application/json' \
    -H 'anthropic-version: 2026-10-21' \
    -H "Authorization: Bearer $ANTHROPIC_API_KEY" \
    -d '{
          "endpoint_url": "https://gateway.example.com",
          "workspaces": {"type": "all"},
          "headers": {"authorization": "Bearer collector-token"},
          "traces": {
            "endpoint_url": "https://gateway.example.com/ingest/spans",
            "max_content_bytes": 4096
          }
        }'
```

The reply is a `TelemetryDestination` object with `type` `"telemetry_destination"` and an `id` such as `tdst_...`. It also carries `created_at`, `updated_at`, `state`, `workspaces` and the fields below. `display_name` is null because the request set none.

**URLs.** `endpoint_url` comes back exactly as registered. Because `traces.endpoint_url` is set, traces are posted to that full URL. Had it been `null`, the target would be the base URL plus `/v1/traces`, here `https://gateway.example.com/v1/traces`.

**Headers.** `header_names` contains `authorization`. The token is absent, since header values are write-only and never returned.

**Content limit.** `traces.max_content_bytes` is 4096, the most content bytes a single exported span may hold. Content means model prompts and responses plus tool inputs and outputs, and the API shortens anything longer before delivery. A `null` value would leave only the API's own maximum. This destination has the default `content_mode` of `metadata_only`, so it stores the value, which takes effect once `content_mode` is `content`.

**Health.** Under `delivery_health.traces`, `last_success_at` remains null until a delivery succeeds, and `last_error` and `last_error_at` remain null until one fails.